**Q: How do I switch on MCP events in Claude Code? I'm on Windows, my teammate is on a Mac.**

MCP events (public beta, Claude Code v2.1.345 or later) let Claude subscribe to a server's events. Start Claude Code from your shell with an environment variable set. On macOS, Linux, or WSL:

```bash
CLAUDE_CODE_EXPERIMENTAL_MCP_EVENTS=1 claude
```

In Windows PowerShell:

```powershell
$env:CLAUDE_CODE_EXPERIMENTAL_MCP_EVENTS = "1"
claude
```

If Claude has no tool for events, first check the account, session, connection, model, and server requirements. When you meet them all, also set `CLAUDE_CODE_EXPERIMENTAL_CODE_MODE` to `0`, which keeps Code Mode off, and start a new session. Subscribe only to events from servers you trust.